**What `next(e)` resolves to in a Claude Code `settings.read` hook**

`next(e)` calls the following handler in the chain, and in a mod's `settings.read` hook it resolves to `{ value }` or `{ deny }`. The `value` is the merged settings, or one source's settings when `e.source` is set; if a hook running after yours returned its own `{ value }`, you get that one. `{ deny }` means a later hook refused the request. It carries no `value`, and you return it unchanged.

```javascript
const read = await next(e)
if (!read.value) return read
```